For teams that want to put AI agents, apps, or websites into deployment within seconds while keeping security and governance in place, the Claude Marketplace lists a product described in exactly those terms. That product is Vercel, and the category label on its marketplace page reads "Agentic Infrastructure | Powered by Claude".